**Signature sheet: positional and named IDs in Claude Managed Agents calls (PHP SDK 1.0.0+)**

Four maintenance calls in the beta Managed Agents API take their IDs in a pattern that is easy to memorize. A vault is the object that stores credentials for MCP servers, and a session resource is something attached to a session, such as a mounted GitHub repository.

| Task | Method under `$client->beta` | Positional first argument | Named parent argument |
|---|---|---|---|
| Change a credential's tokens | `vaults->credentials->update` | credential ID | `vaultID` |
| Retire a vault | `vaults->archive` | vault ID | none |
| See a session's resources | `sessions->resources->list` | session ID | none |
| Change a repository token | `sessions->resources->update` | resource ID | `sessionID` |

Both update calls lead with the ID of the object being changed and name its parent second. Creating a credential is different: `vaults->credentials->create` receives the vault as the named argument `vaultID`, because no credential ID exists yet.

```php
$client->beta->vaults->credentials->update(
    $credential->id,
    vaultID: $vault->id,
    auth: [
        'type' => 'mcp_oauth',
        'access_token' => 'xoxp-new-...',
        'expires_at' => '2026-05-15T00:00:00Z',
        'refresh' => ['refresh_token' => 'xoxe-1-new-...'],
    ],
);

$listed = $client->beta->sessions->resources->list($session->id);
$repoResourceId = $listed->data[0]->id;
$client->beta->sessions->resources->update(
    $repoResourceId,
    sessionID: $session->id,
    authorizationToken: 'ghp_your_new_github_token',
);

$client->beta->vaults->archive($vault->id);
```

The first call writes new tokens into the existing credential, so nothing has to be recreated. The repository change needs the list call beforehand to obtain the resource ID, and `data[0]` is the right entry only when the repository comes first in the list. The archive call needs nothing beyond the vault ID.